# On-call runbook: an alert points at a Managed Agents session

This runbook covers the first minutes of triage for Claude Managed Agents (beta), using only the Claude Console.

1. **Confirm your role.** The session viewer is limited to Developers and Admins. Anyone with another role needs to hand the alert to someone who has one of these.

2. **Find the session.** Go to `platform.claude.com/sessions`. Every session in the workspace is listed there with its status, agent, token usage, cost, creator, and creation time. Match the alert against the agent and creation time, then select the row.

3. **Orient yourself.** The viewer consists of a timeline minimap, a transcript, and the Inspector, a resizable side panel whose tabs are Session, Events, Tools, Resources, and Threads. The minimap zooms, and in a multiagent session it draws one lane for each thread. Selecting a lane switches to that thread, and selecting a mark jumps to its event.

4. **Check the tools.** Open the **Tools** tab. It reports call counts, failures, and median duration for the tools that the session's agents are configured with. Select a tool with failures or a long median to list its calls, then jump to one in the transcript.

5. **Read the raw record.** The **Events** tab lists each raw event on the current thread in the order the server sent it. Select an event to see its JSON. To see events from another thread, switch lanes first.

6. **Expect Deltas only for live messages.** The **Deltas** view of event deltas exists for a message that streamed while the page was open. Messages that finished before you arrived will not have it.